Late on a Sunday, a brewery's developer sees the Claude activity sync failing, and the only colleague with access to the admin pages is away. She assumes she cannot learn what her credential is allowed to do until Monday.

The answer is already in the log. The Compliance API's 403 response prints the key's scopes, meaning its named permissions:

```text
Missing required scopes. Got: ['read:compliance_user_data'] Needed one of: ['read:compliance_activities', 'read:org_audit']
```

Whatever follows `Got:` is what the key carries, here only `read:compliance_user_data`. The second list names the scopes that this read endpoint accepts, and the key holds neither of them. She can identify the mismatch without opening claude.ai or the Claude Console. If the credential is a Compliance Access Key, its scopes cannot change after creation, so her request for Monday is a new key that includes `read:compliance_activities`.